**Rollout memo: token counting across Claude deployment platforms**

*Purpose.* Our services call Claude through more than one provider, and we want each of them to measure prompts before sending. Token counting determines the number of tokens in a message in advance, which lets a service manage rate limits and costs proactively, pick a model for a request, and trim a prompt to a target length.

*Availability.* The feature is stable, not beta. On the Claude API, all active models support it. It is also stable on these platforms:

- Amazon Bedrock
- Amazon Bedrock on bedrock-runtime, where counting goes through Amazon Bedrock's `CountTokens` API
- Claude Platform on AWS
- Claude Models on Google Cloud, Anthropic managed
- Claude Models on Google Cloud, Google managed
- Microsoft Foundry

The bedrock-runtime service needs its own integration task, since its route to a count is the `CountTokens` API.

*Data retention.* Token counting is eligible for zero data retention (ZDR). The eligibility carries a condition: restrictions apply to Covered Models.

*Stored counts.* Any cached count must be labeled with the model it was measured on. Claude Mythos Preview and models from Claude 4.7 onward use a newer tokenizer that turns identical text into roughly 30 percent more tokens than earlier models do. The precise increase varies with content and workload shape. A figure taken on `claude-sonnet-4-6` therefore understates what `claude-sonnet-5-6` will see, and no fixed correction factor is reliable. Each service should recount its prompts against the model it plans to use instead of borrowing numbers measured on an earlier one.